At an architecture firm on a Claude Enterprise plan, the IT manager keeps a spreadsheet by hand. She notes when a setting changes and asks colleagues which files they have put into Claude. The spreadsheet is always out of date.

The Claude Compliance API gives a Claude Enterprise organization access to both kinds of information. Conversation content includes chats, uploaded files and projects. Activity feed events cover user logins, admin actions and configuration changes. An integration from a security or compliance platform brings Claude activity into the dashboards her team already uses.

To start, she asks the organization's Primary Owner to enable the Compliance API in Organization settings > API, which nobody else can do. An access key is then created and the instance is connected to a supported security platform. For Claude Platform, conversation content is not available through the Compliance API.